`tool_choice` cannot be used to force tool use in a Claude API prompt cache pre-warm, the `max_tokens: 0` request that writes the cache ahead of real traffic. Either of these two fragments leads to an `invalid_request_error`:

```json
{"max_tokens": 0, "tool_choice": {"type": "tool"}}
```

```json
{"max_tokens": 0, "tool_choice": {"type": "any"}}
```

The restriction concerns these two values and not the tool definitions. Tools render before the system prompt, so a `cache_control` breakpoint on the last system block of the pre-warm caches tools and system together.